A solar installer's quoting tool keeps its Amazon S3 bucket and Anthropic's permissions in one Terraform file. The developer needs the permissions gone and the stored data untouched, so tearing down everything in the folder is out.

For customer-owned storage in Enterprise Frontier Safeguards (EFS), in beta on Claude Platform, the header of the bucket's Terraform file contains a removal command. It removes only the roles and their policies, which keeps the data.

1. Open the folder that holds the bucket's Terraform file.
2. Run the removal command with the region and values used at setup.
3. Expect warnings about `-target`.
4. Check that every resource in the plan is an `aws_iam_role` or an `aws_iam_role_policy`, then type `yes`.

This is the last retirement step. It waits until the storage destination's delete finishes or the Anthropic account team says to go ahead.